The agent object comes first in every Claude Managed Agents integration. It is created with `POST /v1/agents`, a request whose top-level fields include `model`, `system`, `tools`, `mcp_servers` and `skills`. A session requires the ID of an agent that already exists, with no exceptions, so the order of calls is fixed:

```
POST /v1/agents      (model, system, tools, mcp_servers, skills)
POST /v1/sessions    (agent: "agent_abc123")
```

The second request refers to the result of the first by ID.